**Q: I figured Claude Opus 4.1 was a point release and would be folded into the Claude 4 write-up. Can I just link that one?**

Link the Opus 4.1 card instead. Anthropic gives Claude Opus 4.1 a system card of its own, with detailed documentation of that model, at https://www.anthropic.com/claude-opus-4-1-system-card.

The Claude 4 System Card is a distinct document. It covers the Claude 4 models as a group and is located at https://www.anthropic.com/claude-4-system-card.

So the choice follows the model you're describing: the group card for the Claude 4 models, and the separate card when your text is about Claude Opus 4.1. A page that discusses both needs both links.